**Q: I've built plenty of backend integrations. How does launch-your-agent have an agent trigger an action in my own product, and where does our standard report template go?**

For the trigger, the launch-your-agent interview guide uses a Claude Managed Agents custom tool. The tool defines an `input_schema`, your side executes the action, and your app returns the outcome as `user.custom_tool_result`. Execution stays with you rather than with the agent. The template is a separate case. A repeatable house format or procedure, such as a report template, a triage checklist or a brand voice, maps to a custom skill for the agent. If that skill is small, it gets authored immediately. Otherwise its outline goes into NEXT-DIRECTIONS, the numbered plan of later versions (v1, v2 and onward).